Where a piece of the shopping agent lives depends on how it is run. For the Messages API turn loop, the class is `ShoppingAgent`, from `shopping-agent-runtime`:

```python
from shopping_agent_runtime import ShoppingAgent
```

For the Agent SDK with a console, the package is `shopping-agent-sdk` (`shopping_agent_sdk`). For Managed Agents, the manifest and storefront MCP server are in `shopping-agent/managed-agents/`. The types, `StorefrontBackend`, prompt, tool contracts, gates and executor belong to `shopping-agent-core`, whose import name is `shopping_agent`. This layout is the one used by the anthropics/commerce-agents repository.